Before enabling his minute-by-minute staging health check, Ravi, a site reliability engineer, has two worries. The check might make Claude respond when he hasn't asked anything, and one failed lookup might end the checking for the rest of the day.

His Claude Code mod uses `$.clock.every`, the mods API method that calls a function repeatedly with a delay in milliseconds. That timer's callback runs outside any event. It keeps running between turns, and it doesn't start a turn. If a result does need Claude's attention, the mod has to submit a prompt itself with `$.prompt.submit({ text })`.

A failure doesn't stop the timer either. If the callback throws, the error goes to the debug log and the timer runs again at the next interval, so the debug log is where Ravi looks for failed checks. Timers do stop after the module reloads.